# Worked example: choosing an SDK version for a Claude Tag reporting tool

A Claude Enterprise organization wants an internal tool, built on the Anthropic TypeScript SDK, that manages Claude Tag settings and reports on use. The developer lists each requirement and finds the release that introduced it.

| Requirement | What was added | Version |
|---|---|---|
| Page through analytics reports | `has_more` and `data_refreshed_at` on report pages | 0.136.0 (2026-10-20) |
| Break down usage and cost | Usage and cost reports by dimension | 1.2.0 (2026-10-23) |
| Call Claude Tag at all | Claude Tag endpoints for Claude Enterprise organizations | 1.3.0 (2026-10-23) |
| Filter or group by parent organization | Parent organization filtering and grouping on usage and cost reports | 1.7.0 (2026-11-09) |
| Work with Slack channel settings | `reply_mode` on Claude Tag Slack channel settings | 1.8.0 (2026-11-10) |
| Report Claude Tag activity | Claude Tag metrics in the analytics summaries and users reports | 1.8.0 |
| Set a Bundle's instructions | Update Bundle, plus `instructions` returned on Bundle | 1.9.0 (2026-11-16) |

The highest version in the table is 1.9.0, so that becomes the minimum. Because 1.2.0 marked the older usage and cost reports as legacy, the developer builds on the reports by dimension.

Those releases carried other additions that the tool inherits. Version 1.2.0 added support for message threads, and 1.9.0 added source and error codes to the RBAC (role-based access control) Role read endpoints. From 0.136.0 come workspace rate-limit updates in the Admin API, tool helpers that accept every tool definition field, and a client that yields server-sent events whose names it does not recognize.